A backend developer at a scheduling startup has been asked to make the company's product usable by AI assistants, and she wants to know whether she needs anyone's permission and where to learn how. Anthropic's October 31, 2025 article explains that the Model Context Protocol (MCP), the open standard for how LLMs communicate with external systems, is open-source, so anyone can adopt it to connect AI to applications. Two resources help her. The Model Context Protocol documentation walks through how to build with MCP, and the Model Context Protocol quickstart contains working examples that she can modify for her needs. Her task is to build an MCP server, the side of the protocol through which an application makes its tools and data available, and a single server works with any compatible AI assistant.